**`claude_desktop_config.json`**

`claude_desktop_config.json` is the file in which Claude for Desktop is configured to use Model Context Protocol (MCP) servers. Its location depends on the operating system:

- macOS: `~/Library/Application Support/Claude/claude_desktop_config.json`
- Linux: `~/.config/Claude/claude_desktop_config.json`
- Windows: `$env:AppData\Claude\claude_desktop_config.json`

The file may not exist yet, in which case it must be created. It is edited in a text editor; with VS Code installed on macOS, this command opens it:

```bash
code ~/Library/Application\ Support/Claude/claude_desktop_config.json
```